**Keeping a skill's commands consistent over time**

A command in an Agent Skill should act the same way whenever an agent runs it, whether soon after the skill is written or much later. For commands in `SKILL.md` that invoke an existing package with no bundled script, the way to get that consistency is to fix the tool's version in the command line. This practice is called pinning, and both of these commands show it:

```bash
npx eslint@9.0.0
uvx ruff@0.8.0 check .
```